**Recurrence checks in Claude for Manufacturing**

On recurrence, the Claude for Manufacturing guidance file `absent-is-not-zero.md` tells skills in the Anthropic plugin to report "no searchable history available" when there are no prior records to check. Staying silent would read as "no recurrence," a much stronger claim than the evidence supports. The file also says that a new part or a new process has nothing to recur against, and that skills should state this rather than report a first occurrence as an isolated one.